**`overloaded_error` (529) among the fallback credit token errors**

`overloaded_error` with status 529 is how Claude Platform reports that it cannot verify a fallback credit token right now. The message reads:

```text
fallback_credit_token: redemption temporarily unavailable
```

Fallback credit is a beta feature (header `fallback-credit-2026-07-01`) in which a refusal can carry a token that a retry on another model redeems. Every other `fallback_credit_token:` error is a 400 `invalid_request_error`, so this one is the exception. Nothing in the request needs editing: send it again, token included, before the 5 minutes run out. The SDK already retries this status without extra code.